Beautiful.ai MCP, the presentation connector in the Claude marketplace, includes six tools for creating and exporting. Five of them begin with `create_`, and one handles export:

```
create_presentation
create_slide
create_upload_url
create_public_link
create_password_protected_link
export_presentation
```

These names appear in the tool list on the connector's marketplace page.